**Two levels of read access to Transcripts and Safety Cases**

Decide whether a user needs only current files or earlier versions too, then grant accordingly on your Enterprise Frontier Safeguards (EFS, beta) bucket in Amazon S3. The allowed prefixes are `transcripts/` and the review prefixes `review-cases/`, `review-responses/`, `review-summaries/`, and `review-notices/`.

- **Current files:** `s3:GetObject` under those prefixes, `kms:Decrypt` on the key, and `s3:ListBucket` on the bucket, confined to those prefixes by an `s3:prefix` condition.
- **Earlier versions:** everything above, plus `s3:ListBucketVersions` and `s3:GetObjectVersion`, limited in the same way.